At an engineering firm, Wei built an agent that draws on a very wide range of tools during day-long project sessions. Late in one session, the attempt to condense the conversation is refused, and he wonders whether the conversation's length is the cause.

He checks the response from the Claude Messages API: HTTP status 400 with `error_code: "compaction_too_many_tool_references"`. This code is about tools. It means the conversation references more distinct tools than a `compaction` block can record. What counts is the number of different tools that the conversation refers to, so that is the figure Wei should examine. The error's `details` is a `CompactionTooManyToolReferencesErrorDetails` object holding the same code:

```json
{"error_code": "compaction_too_many_tool_references"}
```